Intervention documentation is category E of the References in Anthropic's clinical-trial-protocol skill (anthropics/healthcare repository). It cites the manufacturer's Investigator's Brochure or Instructions for Use (IFU), with version and date, and the device's technical specifications. Entries are marked TBD if needed. The skill's templates read:

```
[Manufacturer]. [Drug/Device Name] Investigator's Brochure/IFU. Version [X]. [Date]. [Mark TBD if needed]
[Manufacturer]. [Device Name] Technical Specifications. [Date]. [Mark TBD if applicable]
```